A batch action, in Claude's `computer_toolset_20260801` computer use toolset, is a single turn holding several `tool_use` blocks. Each block puts the member tool, meaning the specific desktop action, in `name` and carries `"toolset_name": "computer"`. Here is one such block, from a `claude-opus-5-6` response:

```json
{
  "type": "tool_use",
  "id": "toolu_017nJn3RgSCkTMwuZDb4uUov",
  "name": "screenshot",
  "toolset_name": "computer",
  "input": {}
}
```

Your application runs every call in the batch, inside an environment that you control.